**Q: I'm new to this. How does an MCPB bundle know how to start my server?**

The launch details live in the `server` block of the manifest. MCPB packages a local stdio MCP server with its runtime, and in schema v0.4 the block has three parts. `type` is `"node"`, `"python"` or `"binary"`. `entry_point` is a relative path to the main file and is only informational. `mcp_config` holds `command` (the executable to launch), `args` (the argv array) and `env` (environment variables). A Node server looks like this:

```json
"server": {
  "type": "node",
  "entry_point": "server/index.js",
  "mcp_config": {
    "command": "node",
    "args": ["${__dirname}/server/index.js"]
  }
}
```

Here `${__dirname}` expands to the absolute path of the unpacked bundle directory, which is how `args` refers to a file inside the bundle.